The maker of a Claude-powered crossword-clue generator has been fixing failures by opening any transcript that looks bad and editing the prompt to match. Scores climb, but the developer has now read half of the cases meant to judge the result.

Eval hill-climbing for Claude apps (`/claude-api hillclimb`) prevents this by dividing two jobs. The eval set is split into train, the cases whose transcripts may be read, and test, the held-out cases that are only scored. An analyzer subagent proposes each change and receives train data alone. The outer session, which runs the loop, opens no transcripts and sees only scores when choosing changes. Because the one component that proposes changes never sees test material, no test case can shape a proposal. This separation is the data-isolation guarantee.